**`safeguards-data/slab/` and `review-responses/` in a customer's bucket**

`safeguards-data/slab/` and `review-responses/` sit one level deeper in a Google Cloud Storage bucket that your customer holds for Enterprise Frontier Safeguards (EFS) on Claude Platform. The customer's folders are under this prefix:

```
<organization ID>/<user profile ID>/
```

Other EFS instructions show `<organization ID>/` alone, which doesn't fit this case. `review-responses/` is where Anthropic reads the customer's responses to Safety Cases. The longer prefix also applies to the access that the customer grants reviewers, so tell the customer about it.